# Exercises with solutions: operating EFS customer-owned storage

These exercises cover Enterprise Frontier Safeguards (EFS, in beta) with an Amazon S3 bucket in your own AWS account. **Test setup** is the Claude Console's check of that bucket.

**1.** You changed `RoleDigest` in the CloudFormation command, and the test can't assume the verify role. The stack that deployed successfully predates your first deploy for this bucket, and `BucketName` shows this bucket. What now?

*Solution:* Your deploy altered a stack belonging to another bucket. Stop running commands and contact your Anthropic account team at once. Had the older stack shown a different bucket, you would leave it untouched and run the dialog's command for this bucket.

**2.** One check fails: "Another organization's External Storage". Name the causes.

*Solution:* Another Anthropic organization, possibly a deleted one, used part of the setup, or a different AWS account is using the bucket name. An AWS account that another organization used can be kept. Confirm that you deployed the dialog's file for this bucket, and retest.

**3.** You fixed a problem but the dialog is closed. How do you retest?

*Solution:* In **Storage destinations**, click **Finish setup**, then **Test setup**. An open dialog offers **Test again**. Report a continued failure to the account team.

**4.** A save reports only that workspace settings failed to update.

*Solution:* As with "can't check the bucket's setup", verify the bucket under both **Sealed Safety Data storage** and **Safety Case and Transcript storage**, save again, and escalate a repeat.

**5.** A save says Anthropic doesn't offer Human Review of data in your own storage. What was saved?

*Solution:* Nothing, and likewise when the error says EFS needs Anthropic Human Review off. If Anthropic's approval isn't missing and organization policy isn't the cause, reload, save again, and escalate if it recurs.